**Why Claude Code prints a chained command instead of disabling a plugin**

You ask Claude Code to turn off a marketplace plugin, and it declines, showing a chained command in its place. The cause is a second plugin that is still enabled and has declared the first as a dependency, meaning a plugin it relies on. The printed command handles the ordering for you by disabling the two in the correct sequence.